**Am I right that the Airwallex plugin for Claude has tools for looking things up, like balances and exchange rates, and doesn't just create records?**

Yes. The Airwallex listing in the Claude marketplace names four account and currency lookup tools. Three concern the account: `get_account_balances`, `get_account_details` and `list_balance_history`. The fourth, `get_fx_rate`, concerns FX, or foreign exchange, rates. On the billing side, the Airwallex plugin also lists `list_billing_coupons` and `list_billing_customers`. These lookup tools appear in the same list as creation tools such as `create_billing_coupon` and `create_billing_customer`.